**How to review an organization's Plugins before deleting any**

These steps use the organization Plugins resource of the Claude API.

1. **List what exists.** Send the request below. The response covers Plugins created under the organization, ordered from newest to oldest. It is not limited to the organization's own plugin marketplaces, since Plugins in members' personal plugin marketplaces are listed as well.

```
GET /v1/organizations/plugins
```

2. **Look up an individual Plugin.** Get Plugin retrieves one Plugin by its ID.

```
GET /v1/organizations/plugins/{plugin_id}
```

3. **Keep both kinds of owner in mind.** The resource defines `PluginOwnerType` as `"organization"` or `"user"`, and `PluginOwner` as either `PluginOwnerOrganization` or `PluginOwnerUser`. A separate type, `PluginActor`, is either `PluginUserActor` or `PluginAPIActor`.

4. **Treat unfamiliar entries with care.** Anthropic's API reference warns: "Do not delete a Plugin only because your pipeline did not create it: a member or an administrator might have added it in claude.ai."

5. **Delete once the decision is settled.** Delete Plugin removes the Plugin and every version it holds. The removal is permanent and works exactly as it does when an administrator deletes the Plugin in claude.ai.

```
DELETE /v1/organizations/plugins/{plugin_id}
```

The delete call reaches Plugins of either owner. It can remove one that belongs to the organization or one that belongs to a member, and that includes a member who has since left the organization.